`inferenceBedrockAwsDir`, called "AWS config directory" in the app, is a managed-configuration key of Claude Desktop on 3P (third-party). It is a string, has existed since version 1.2581.0, and points to the folder holding the AWS config/credentials files. When no bearer token is set, it defaults to `~/.aws`. A value sent by a bootstrap server needs the user's approval by default, unless machine-scoped device management set that server's address.